Six platform modules but only five Cargo features: the counts differ in the beta Anthropic Rust SDK because Amazon Bedrock's two modules share one feature. Bedrock on `bedrock-mantle` uses module `bedrock_mantle`, Bedrock on `bedrock-runtime` uses module `bedrock`, and feature `bedrock` enables both. Claude Platform on AWS pairs module `aws` with feature `aws`. For Claude Models on Google Cloud, the Google managed offering uses `vertex` for both names, while the Anthropic managed one uses module `google_cloud` and feature `google-cloud`. Microsoft Foundry uses `foundry` for both. Every module is imported from `anthropic::platforms`.